**Can I round-robin requests across my agent containers?**

*We've outgrown one host for our long-running Claude Agent SDK sessions. My plan was an ordinary load balancer that spreads requests evenly, like any stateless API.*

A load balancer in front of a pool of containers is right, but the sessions aren't stateless. Each one is tied to a running subprocess in a particular container. Pin each session to one container by applying consistent hashing to `sessionId`, a routing method that maps the same ID to the same container. A pinned session keeps reaching the same container, and therefore the same running subprocess.

That lasts until the session is evicted or the container restarts. For sessions users expect to resume after a restart, mirror transcripts to durable storage with a `SessionStore` adapter.